**Q: Why does Claude Desktop on third-party (3P) have three folders starting with `claude-code`, and what's `vm_bundles/`?**

The folders `claude-code/`, `claude-code-fixed/`, and `claude-code-vm/` in the application-data directory hold Claude Code itself in three forms: the Claude Code binary, on macOS a copy of it that Code sessions can start from, and a Linux build of it for Claude's virtual machine (VM).

`vm_bundles/` also relates to the VM. It contains a cached copy of the VM workspace bundle, but it is more than a cache: it also has the data disk that the app creates to hold tasks' home directories inside the VM. On macOS, the application-data directory is `~/Library/Application Support/Claude-3p/`.